Investigation in claude-tag-oncall, the oncall plugin for @Claude Tag in Slack, leans towards fixing. The plugin has Claude pair a confirmed finding with a concrete fix proposal covering what, where, expected effect, how to verify and how to undo. Once the fix is run, whether by Claude or by a person, Claude is to check the same signal and show before/after. If Claude can't act, it is directed to hand over the exact steps and name who could run them.